`access_token` and `expires_at` are direct children of `auth` in an `mcp_oauth` credential, the OAuth credential for an MCP (Model Context Protocol) server that a Claude Managed Agents (beta) vault stores. One level down, under `refresh`, are `refresh_token`, `token_endpoint`, `client_id` and `scope`. The `scope` value is a space-separated string. This PHP array shows both levels.

```php
$auth = [
    'type' => 'mcp_oauth',
    'mcp_server_url' => 'https://mcp.slack.com/mcp',
    'access_token' => 'xoxp-...',
    'expires_at' => '2026-04-15T00:00:00Z',
    'refresh' => [
        'token_endpoint' => 'https://slack.com/api/oauth.v2.access',
        'client_id' => '1234567890.0987654321',
        'scope' => 'channels:read chat:write',
        'refresh_token' => 'xoxe-1-...',
        'token_endpoint_auth' => [
            'type' => 'client_secret_post',
            'client_secret' => 'abc123...',
        ],
    ],
];
```